**Does a strategic question mean sitting through all nine parts of the scientific-problem-selection framework?**

Not by default. For strategic questions, the scientific-problem-selection skill in the bio-research plugin of Anthropic's anthropics/knowledge-work-plugins repository tells Claude to draw on the specific modules most appropriate to what was asked. The numbered modules, which the framework calls skills, are grouped by purpose. Skills 1-4 serve future project planning: ideation, risk, optimization and parameters. Skills 5-7 serve navigation of a current project: decision trees, adversity and inversion. Skill 8 covers communication and synthesis, and Skill 9 covers comprehensive workflow orchestration.